Once you have cloned the open-source Claude for commerce repository, you do not need to port its design to your own catalog, order, or pricing systems entirely by hand. A tool that ships with the blueprint can read the clone, use it as the reference, and build a shopping or merchant agent against the systems you run. That tool is the blueprint's Claude Code plugin, and the repository README explains how to install it.